`browser_toolset_20260801` is a client toolset, and Anthropic does not run its browser actions. As a result, the browser stays in the developer's own environment. The developer's application hosts the browser in which the agent reads pages and acts, while the browser use tool gives the agent the means to do that reading and acting.